Junie, the JetBrains coding agent, uses multiple AI models, but JetBrains depends on Claude for complex coding challenges, according to Anthropic's case study. Andrew Zakonov, a product leader of Junie, explained the policy: "Our philosophy is simple: it's our job—not developers—to determine which model performs better for a task." He credited a data-driven approach with constant testing and benchmarking for guiding Junie's model choices.